**Organization owner and IT help desk: who handles what in Claude for Government**

The organization's owner is the contact for a Claude for Government user's questions about access or allowance, where allowance means the amount of usage available before a limit resets. The IT help desk is the contact for questions about the Claude Desktop app itself. A user who has filled a limit and wants to discuss it goes to the owner, while a user whose app is misbehaving goes to the help desk.